One memory serving both a conversation and a task, with its contents decided by the user, is the change that a Claude changelog entry announced. The two places it covers are chat and Cowork in the cloud. The Claude feature that the entry describes is called Memory, and the entry's headline reads "Memory now works across chat and Cowork, and you decide what is in it".